"Can I get a chart of the scores?" asks the lead of a team whose Claude app writes real-estate listing descriptions. The team evaluates the app with the claude-api skill's build-eval workflow, and its `report.html` came from the lite builder, `build-report-lite.mjs`. That page has a per-variant summary, a sortable per-case table and a link to each trace file, but it has no charts. The developer's first idea is to swap the report for a custom dashboard.

The workflow allows the chart and rules out the swap. A view that the report does not show, which for the lite report could be a chart, a diff on the page or a dashboard, is built as an extra page beside `report.html`. It never takes the report's place. The developer therefore leaves the generated `report.html` as the deliverable and adds the requested chart as a second page next to it.